The AgentMail connector lets an agent in Claude work with email drafts through six tools. `create_draft` starts a draft, `list_drafts` lists the drafts, `get_draft` reads one, `update_draft` revises it, `send_draft` sends it and `delete_draft` discards it. Sending a draft supports scheduling, so the draft capability covers creating, listing, reading, updating, sending (with scheduling) and deleting.